A law school's educational technologist supports a clinic where student work waits for the professor's sign-off. The professor asks her where that waiting list is kept and what it records about each document.

In Anthropic's Claude for Law School Clinics plugin (legal-clinic), the supervisor-review-queue skill keeps its queue at `references/review-queue.yaml`. The skill is active only under the "formal review queue" supervision style. Each entry looks like this:

```yaml
- id: Q-001
  type: "draft"  # intake | draft | memo | status | client-letter
  client: "[name or ID]"
  student: "[name]"
  submitted: [timestamp]
  flags:
    - rule: "Court filing"
      detail: "Eviction answer — always queued"
  content_path: "[path to the document]"
  status: "pending"  # pending | approved | edited-approved | returned
```

The `type` is one of five kinds of work, each flag pairs a `rule` with a `detail`, and `content_path` points to the document. The `status` is pending, approved, edited-approved or returned.